A school district analyst has plotted attendance for twelve schools, each line in its own bright color. The superintendent cares about one school whose attendance dropped, and he cannot find it in the tangle.

The color guidance in create-viz, the charting skill of Anthropic's Data Analyst plugin, addresses this with four rules for Claude to apply. The palette should be consistent and colorblind-friendly. Color should carry meaning and not serve as decoration. The key data point or trend should be highlighted with a contrasting color. Less important reference data should be greyed out.

Applied to the attendance chart, the school in question gets the contrasting color and the other eleven lines turn grey as reference. The analyst can name the school to highlight in the additional instructions at the end of the `/create-viz` command.